**Editor's notes on an out-of-date Claude API tutorial**

Thank you for the draft. It needs four corrections before we publish.

**1. State the target version.** The Claude API has three dated versions: the initial `2023-01-01` release, then `2023-06-01`, then `2026-10-21`, which is the newest. Anthropic advises using the latest whenever possible, so write for `2026-10-21`, and point readers who have existing code to the guide "Migrating to API version 2026-10-21".

**2. Cut the chapter on tuning randomness.** It sets `temperature`, `top_p`, and `top_k` on Messages API requests. Version `2026-10-21` removed all three parameters. A reader on that version who copies any of those examples will receive a 400 error, whichever model they choose.

**3. Fix the streaming loop.** The draft overwrites its buffer on each event:

```python
text = piece
```

That suited the earlier format, in which each event repeated everything so far (`" Hello"`, `" Hello my"`, `" Hello my name"`). Version `2023-06-01` made completions incremental, so the stream delivers `" Hello"`, `" my"`, `" name"`, `" is"`, `" Claude."`. The loop has to append:

```python
text += piece
```

**4. Remove the dead checks.** The draft waits for a `data: [DONE]` event and inspects responses for `exception` and `truncated`. Version `2023-06-01` removed that event as unnecessary and also removed those two legacy values.